The Cyber Verification Program asks for certain things on Amazon Bedrock, and those needs are set out for that platform specifically. An organization that runs Enterprise Frontier Safeguards (EFS) on Bedrock, where EFS is in beta and is set up through AWS, and that wants to use the program should check what the program needs on Bedrock as a task of its own.